# Design note: what our run history keeps from `WorkflowOutput`

Our internal tool launches workflows through the TypeScript Agent SDK's `Workflow` tool and shows a history of runs. This note records which fields of the tool's result, `WorkflowOutput`, go into each history row and why. Every field discussed below is optional in the type, so each column accepts an empty value.

**Labels.** The row title comes from `workflowName`, which holds the `meta.name` of the workflow script. The subtitle comes from `summary`, a single line saying what the workflow does.

**Debugging link.** Subagent transcripts are written during execution to the directory named in `transcriptDir`, so the row links there.

**Resume handle.** We cannot use one column for every run. `runId` is the value that a later `Workflow` invocation accepts as `resumeFromRunId`, but runs with status `"remote_launched"`, which were dispatched to a cloud session, do not have it. For those, the cloud session URL in `sessionUrl` plays that role. The row stores whichever applies:

```typescript
function resumeHandle(out: {
  status: "async_launched" | "remote_launched";
  runId?: string;
  sessionUrl?: string;
}) {
  return out.status === "remote_launched" ? out.sessionUrl : out.runId;
}
```

**Edit and rerun.** We do not keep our own copy of the script for reruns. The persisted script for the run lives at `scriptPath`; after a developer edits the file, passing the same path back as `scriptPath` reruns the workflow with no need to resend the script.

**Two severities.** `warning` and `error` get separate treatment. A `warning` blocks nothing. One example is a notice that local git state has diverged from the pushed branch that a cloud session will clone, and we display it as a note on the row. An `error` is set when the script fails its syntax check and means that the run did not start despite the launched status, so we mark the row as not started.